**Cutting tokens spent on both MCP tool definitions and tool results**

A Model Context Protocol (MCP) host with many tools spends tokens in two places: on tool definitions and on tool results. Both costs shrink when the model first finds the relevant tools through a discovery tool such as a `search_tools` meta-tool, loads those schemas, and then produces one script that invokes several tools in a single execution pass. The model's context stays focused on reasoning instead of carrying data. The first half of this workflow is progressive discovery, and the second is programmatic tool calling, or code mode.